Earlier Claude SDK releases, meaning those whose `client.beta.skills` still sends the `skills-2025-10-02` header, are typed to the beta shapes of the Skills API, with fields such as `display_title` and `latest_version`. For Python these are releases before 1.2.0, and for TypeScript those before 0.122.0. Code that depends on these types should remain on an earlier release until it has been migrated.